To enable programmatic tool calling, which lets Claude call your tools from code it runs in a container, a Claude API request has to include the code execution tool. The tool version matters: it must be `code_execution_20260120` or later. The entry in the `tools` array looks like this:

```python
{"type": "code_execution_20260120", "name": "code_execution"}
```

The model must support the feature as well; Claude Haiku 4.5 accepts this tool version without supporting programmatic tool calling.